**Learning early that a project should be dropped**

Finding out that a project depends on too many improbable assumptions is useful when it happens before years have gone into the work. In that case the candid outcome of a risk analysis can be to choose another project. This is the position of the risk assessment skill in Anthropic's Bio-Research plugin, which words the verdict as "This has too many miracles."